**How to check and change a user profile's keys and buckets for Claude on Google Cloud's Agent Platform**

Suppose a user profile has storage buckets set in two regions, and the bucket for one of them needs to change. The beta Claude API handles this through its Google-managed data controls, which cover the profile's encryption keys and storage buckets for Claude on Google Cloud's Agent Platform.

**1. Read the current settings.** Call the endpoint named "Get Google-Managed Data Controls", with the profile's ID in place of `{user_profile_id}`:

```
GET /v1/user_profiles/{user_profile_id}/providers/google/data_controls
```

It returns the keys and buckets of that profile, together with the status of each region.

**2. Send only the change.** The endpoint named "Update Google-Managed Data Controls" sits at the same path and takes the `POST` method:

```
POST /v1/user_profiles/{user_profile_id}/providers/google/data_controls
```

Include the region whose bucket is changing and omit the other. Regions that are left out of the request stay as they are, so the second region keeps its bucket. Controls follow the same rule: one that the request omits is not altered.

**3. Read again.** Repeating the `GET` call retrieves the keys, the buckets and the per-region status after the update.

The same `POST` endpoint serves other changes too. It can change the encryption key set for a region, and it can turn a control on or turn it off. Leaving a control out of the request does not switch it off, because omitted controls keep their current state.